**Troubleshooting a Claude Enterprise domain claim**

These entries cover domain claiming, the Enterprise-only feature that migrates personal Claude accounts (Free, Pro, Max) on a verified domain into the Enterprise workspace over a 30-day window.

**A user can't sign in to the Enterprise workspace.** Check whether they are in your identity provider (IdP). People outside the IdP can't sign in, and their personal account is deactivated at the 30-day deadline, which leaves them locked out. Your IT team needs to add them to the IdP.

**After migration, users see a message at login telling them to contact their admin.** On a plan purchased through the AWS Marketplace, this appears when the organization has too few seats for migrated users. On a plan purchased directly through Anthropic, the shortage shows up instead as an error in organization settings prompting you to buy more seats.

**Accounts on a newly verified domain got no email or banner.** A claim includes only the domains verified at the moment it was initiated. Only one claim runs at a time, so let the current window end, review the new domain's accounts, and initiate a new claim.

**Both SCIM and JIT provisioning are switched on.** The two provisioning methods shouldn't be enabled together, and SCIM takes precedence when both are active. With SCIM enabled, provisioned accounts are linked to migrated accounts by matching email address.

**A user's Pro or Max subscription wasn't canceled at the deadline.** Paid subscriptions are normally canceled automatically with a prorated refund, and leftover usage credits are refunded. Subscriptions bought through the Apple App Store aren't canceled by the claim; the user cancels those in their Apple ID settings.